Beatrix runs the documentation site for an open-source library. She restricts most automated visitors, but she wants developers who ask Claude Code to look up her pages to get through. Until she knows how that traffic names itself, she cannot write a rule for it.

Claude Code fetches web pages with its `WebFetch` tool. Version 2.1.83, released March 25, 2026, improved `WebFetch` to identify as `Claude-User`, so that site operators could recognize Claude Code traffic and allowlist it via `robots.txt`.

Beatrix looks for `Claude-User` to pick out these requests, and she adds an entry for `Claude-User` to her site's `robots.txt` that allows the documentation paths. The identification arrived with 2.1.83, so it applies to visitors who run that version of Claude Code or a later one.